# Support desk playbook: an end customer may be under Anthropic enforcement

**Applies to:** support staff at a company that operates a gateway to the Claude API and identifies customers with user profiles.

**Background.** User profiles launched on October 20, 2026. They tell Anthropic which end customer each API request is for, which lets a safety enforcement action apply to that customer instead of our whole organization. The `/v1/user_profiles` endpoints were supported in both the SDK and the `ant` CLI.

**When one customer opens a ticket**

1. Find the customer's user profile.
2. Read `enforcement_status` and `enforcement_actions`. Added on October 21, 2026, these fields show whether Anthropic has restricted or banned the customer.
3. Copy both values into the ticket before replying.

**When several tickets arrive together**

Skip the one-by-one lookups. List profiles with the `enforcement_status[]` filter, also added on October 21, 2026, to get the profiles that have an open restriction or ban. Compare that list with the ticket queue.

**Hearing about it before the customer writes in**

Organization webhooks were added to the Admin API in beta on October 20, 2026. Engineering registers a webhook endpoint through `/v1/organizations/webhooks`, sending the `webhooks-2026-10-07` beta header. There are two event types:

| Event type fires when | Desk action |
|---|---|
| Anthropic restricts or bans one of our user profiles | Flag the account |
| The restriction or ban ends | Clear the flag |

Access to organization webhooks is requested through our Anthropic account team. Until it is granted, the desk lead runs the filtered list at the start of each shift.